**`model` and `mcpServers` (TypeScript Agent SDK)**

`model` and `mcpServers` are both properties of the TypeScript Agent SDK's `Options` object for `query()`. `model` is a string holding either a Claude model alias or a full model name; when omitted, the CLI's default applies. `mcpServers` holds MCP server configurations as a `Record<string, McpServerConfig>`, which maps names to config objects, and its default is the empty object `{}`. Here `modelName` is a string and `docsServer` is an `McpServerConfig`.

```typescript
const options = {
  model: modelName,
  mcpServers: { docs: docsServer },
};
```